The internal service that Lars's Claude Code plugin talks to has moved to a new address. Lars administers a dozen build machines and wants a script to change that one setting everywhere, without disturbing the plugin's other saved settings.

`claude plugin configure` with `--values-stdin` does this in Claude Code v2.1.285 or later. It reads a JSON object that maps option keys to single-line string values. Lars writes the new address into a file named `values.json`:

```json
{"api_url": "https://example.com"}
```

His script then passes the file on stdin, using the plugin's full id as `claude plugin list` shows it:

```bash
claude plugin configure formatter@my-marketplace --values-stdin < values.json
```

Options that are left out of the object keep their saved values, so the file needs only the `api_url` key.